**Q: Who actually does the in-depth vetting of servers listed in the MCP Registry?**

Mostly parties other than the registry. The official Model Context Protocol (MCP) Registry is a community-supported project, and its capacity for active moderation is limited. For deeper moderation it largely depends on two groups. Upstream are the package registries, such as NPM, PyPI and Docker. Downstream are the subregistries, such as the GitHub MCP Registry, which may apply moderation policies of their own. Because of this arrangement, the official MCP Registry offers no moderation guarantees, and anyone consuming its listings should assume that little or no moderation has taken place there.